A university's programming course offers an assistant with access to each student's project files. Instructors want students to get explanations when they wonder aloud about a bug, yet the assistant sometimes rewrites the code straight away.

How readily current Claude models, including Claude 4.6 and later, take action can be steered by prompt. To make Claude more hesitant and less prone to start implementing immediately, the developer adds a block such as this:

```text
<do_not_act_before_instructions>
Do not jump into implementation or change files unless clearly instructed to make
changes. When the user's intent is ambiguous, default to providing information, doing
research, and providing recommendations rather than taking action. Only proceed with
edits, modifications, or implementations when the user explicitly requests them.
</do_not_act_before_instructions>
```

Under these instructions, a vague remark like "this loop seems slow" calls for information and recommendations. An edit is reserved for the moment a student explicitly asks for one.